# Troubleshooting: `report.html` shows no charts or transcripts

**What you see.** After an eval built with the Claude API skill (`/claude-api build-eval`), the report opens with a summary per variant and a sortable table of cases. Each row links out to a trace file. No conversation is displayed on the page, and there are no trend charts.

**Cause.** The report came from `build-report-lite.mjs`, and this is its normal output. The lite builder is always extracted with the skill. It writes one static `report.html` whose table holds the primary metric per variant, the split, the tags and the prompt. It does not inline transcripts or draw charts.

The richer view belongs to `build-report.mjs`, which adds every metric's score, side-channel columns, click-through transcripts with rendered tool calls and attachments, per-round diffs and trend charts. That file and its `lib/` are not extracted with the skill, so it is usually absent.

**What is unaffected.** Both builders live in `shared/evals/report/`, read the same flow directory and write the same `trajectory/scores.tsv`. The lite report is a valid deliverable, and transcripts are reachable through its trace links.

**Fixes to avoid.**

- Writing an HTML index by hand to replace the report.
- Searching the project for a `build-report.mjs`, or copying one into the project to run from.
- Running a file of that name found anywhere other than the extracted skill directory.

The full builder counts only when it sits next to the lite one in that directory. A builder executes unattended every round under the user's standing approval. The skill directory lies outside the project, where a write still triggers a permission prompt, whereas a write to the working directory can land silently.